MyBills AI, a Claude marketplace plugin for household bills in India, fetches a bill from the company that issued it. Once the user has picked the company and sent the number on the bill, the plugin shows three details in the chat: the amount, the due date and the name on the bill. This applies to electricity, water, piped gas, mobile postpaid and broadband bills.